**We switched our agent from Claude Sonnet 4.6 to Claude Sonnet 5 and it now calls tools a lot more and keeps checking its own work. Did we break something in the prompt?**

Probably not. What you describe matches the default character of Claude Sonnet 5, which is more agentic than Claude Sonnet 4.6 without any prompt changes. Two behaviors account for the difference. First, Claude Sonnet 5 is quicker to pick up the tools that you give it. Second, it enters self-verification loops more readily, meaning rounds in which it goes back and checks what it has just done. An unchanged prompt can therefore produce a trace with more tool calls and more checking steps on Claude Sonnet 5 than it did on Claude Sonnet 4.6.